**Q: I'm new to this plugin. The rebalance review already gives me a drift table, so what's the extra "Portfolio Analytics" step for?**

The two answer different questions. In the portfolio-rebalance-review skill from Anthropic's Claude for Financial Advisors plugin, the drift table shows where a household sits against its reference. Step 2b, Portfolio Analytics, shows how much risk that position carries and what happens to it under stress. It supplies the volatility and stress-test reads behind questions like "if rates rise, how does that affect my portfolio?" and "is my equity too high?". These results are added on top of the figures that the portfolio platform supplied in Step 1, and they never replace those figures.